**A runner that answers the wrong question about a skill**

A team wants to learn whether its Claude agent locates and applies a skill in normal operation, yet its eval runner pastes the skill text straight into the system prompt. The scores then reflect content quality alone, since the model never had to find anything. To test finding and use, the runner has to load the file the way the app really does, through the skill-discovery path. System-prompt appending remains valid when only the content is under test, so `/claude-api hillclimb` confirms which measurement is wanted and matches the runner to it.